Early in a migration, a hotel's guest-messaging bot flunked its eval on the less expensive Claude setups, and the developer marked them as dead ends. The prompt has since been cleaned up on a fixed model and scores well.

Those failures were recorded under the old prompt, and the verdicts expire when the prompt changes, because cleanup can make a previously failing cheaper setup viable. An eval-driven cost-reduction search treats each model-and-effort pair as a cell in a grid. After the prompt work, it re-tests one neighbor "down-left" of the incumbent, the cell currently chosen. There are two candidates: the same model at one effort notch lower, or one model tier lower at the effort that just passed.

The developer picks one and runs the eval with the new prompt. If it passes under the incumbent's cost, it goes to the final confirm; otherwise the incumbent stays.